**Q: When a Zoom webhook arrives for an account that never installed my app, I figured the handler should answer with an error status. Does the Zoom plugin's example do that?**

It doesn't. The multi-tenant webhook example in the Marketplace Publishing & ISV Guide of the partner-built Zoom plugin for Claude (`anthropics/knowledge-work-plugins`) logs the unknown account and still returns HTTP 200:

```javascript
const installation = await getInstallation(accountId);
if (!installation) {
  console.log(`Webhook for unknown account: ${accountId}`);
  return res.status(200).send(); // Still return 200
}
```

For an account that has installed the app, the handler calls `processEventForCustomer(accountId, event, payload)`, which dispatches on the event name. `meeting.started` goes to `handleMeetingStarted` and `recording.completed` goes to `handleRecordingCompleted`. After processing, the handler returns 200 as well.